**Q: I gather the custom skills that claude-automation-recommender suggests differ in who can trigger them, and most are for the user to run. Is that so?**

Yes. The claude-automation-recommender skill in Anthropic's claude-code-setup plugin lists eight custom skills to create, each with an invocation mode, and six are user-only: create-migration (with validation script) for a database project, gen-test (with example tests) for a test suite, new-component (with templates) for a component library, pr-check (with checklist) for a PR workflow, release-notes (with git context) for releases, and setup-dev (with prereq script) for onboarding. One is Claude-only: project-conventions, for code style. The remaining skill, api-doc (with OpenAPI template) for API routes, is marked "Both", so Claude or the user can invoke it.